One form of Claude Code's disabled-API-key error belongs to the Claude Desktop app:

```text
Your organization has disabled API key authentication · Sign in again with your claude.ai account
```

It appears in a session that the Desktop app runs, such as the Code tab or Cowork, when the Console organization's admin has turned off API key authentication. The fix is to sign in again from the app. The message requires Claude Code v2.1.169 or later.